**Briefing: The Security Baseline for Zoom Meeting SDK Apps on Electron**

Three security rules close the Setup Guide for the Zoom Meeting SDK on Electron, a document in the meeting-sdk skill of the partner-built Zoom plugin in Anthropic's knowledge-work-plugins GitHub repository. The guide calls them its security baseline, and each one addresses a different part of the integration.

**The secret.** The SDK secret is to be kept off the client. Elsewhere in the guide, the work of generating and signing SDK JWTs (JSON Web Tokens) is given to a backend endpoint: the prerequisites list one for signing, and the setup checklist calls for implementing a secure one for generation.

**Raw data in transit.** The rule is worded "Gate any raw data transport with encryption and access controls." It names two protections, encryption and access controls, and asks for both. It applies to any raw data transport that the integration has.

**Process boundaries.** An Electron app has a renderer process and a main process, which exchange messages through inter-process communication, or IPC. The baseline says to validate all IPC boundaries between the renderer and the main process.

A reviewer can turn the baseline into three questions. Is the SDK secret absent from the client? Where raw data is transported, is that transport both encrypted and access-controlled? Has every IPC boundary between renderer and main process been validated?